A hot-sauce maker imagines opening his new Instagram carousel to find his bottle on slide 1 and clouds over green hills on slides 2 and 3. He supplied one photo and wants to understand how that could happen without any error.

The gotchas file of the canva-creator skill, in Anthropic's small-business plugin, describes this failure. Multi-image social templates, such as Instagram carousels and product grids, can have 3 or more image slots, the places where a picture goes. When the brief gives 1 photo and the template demands 3, the unfilled slots silently render Canva's stock landscape graphic. The design looks "complete" until the owner opens it.

The warning applies only to social templates with multiple image slots, because email rows skip Canva entirely in this skill. The skill has Claude list slots individually and ask about any gap before generating.